# Turn by turn: what the Python thread helper sends to the Messages API

Message threads (beta) let the Claude Messages API hold a conversation briefly so that later requests carry only new messages. Anthropic recommends the SDK thread helper over filling in the `thread` request field by hand. This trace follows a short script that uses the Python `anthropic` SDK (2.2.0 or later) and notes the network traffic at each step.

```python
import anthropic

client = anthropic.Anthropic()

thread = client.beta.messages.thread(          # step 1
    model="claude-opus-5-6",
    max_tokens=16000,
    system="You help visitors plan a museum trip.",
)

thread.send({"role": "user", "content": "We have two hours on Saturday."})          # step 2
reply = thread.send({"role": "user", "content": "Which gallery should be first?"})  # step 3

for block in reply.content:                    # step 4
    if block.type == "text":
        print(block.text)
```

**Step 1: no traffic.** The call builds a local helper object and records the conversation-wide settings. No thread exists on the server yet.

**Step 2: a create request.** The first `send` brings the thread into being, and the system prompt travels with it. The helper adds the beta header, `message-threads-2026-08-12`, so the script never mentions it.

**Step 3: a continue request.** This `send`, like every one after it, continues the thread. The script supplies nothing but the new user message, because `model`, `max_tokens` and `system` were given once in step 1. The helper drops `system` and `tools` from the request. That matters because the API answers a continue request containing either field with a 400.

**Step 4: no traffic.** The value returned by `send` is an ordinary message. The loop walks its content blocks and prints those whose type is `text`, exactly as it would for a request made without a thread.